**Q: How do I rerun MCP tunnel setup on Argo CD? Claude Enterprise, and we bring our own CA.**

There are three steps:

1. Set `setup.skip: false`.
2. Start a full sync. If you are recovering from a failed sync, start it the way the fix for an Argo CD sync that fails at setup describes.
3. Because you use your own certificate authority (CA), set `setup.skip` back to `true` afterward.

Step 3 is specific to installs with their own CA. Keep the `mcp-tunnel` Secret while you do this, because it can hold a CA already on the tunnel, which setup keeps. If setup needs a token and has no valid one, run it with a new setup token instead.